# When one Claude Code policy silently cancels another

Luis, an endpoint engineer, turned on the sandbox through an MDM profile and put the outbound site allowlist in a managed settings file. The allowlist never took effect, and nothing warned him.

This is Claude Code's default behavior. It ranks managed settings sources in this order: server-managed settings, MDM or OS policy, managed settings files, then the HKCU registry. It applies only the first source that has a policy key and ignores the rest without a warning, except for a few keys read from every admin source. Luis's MDM profile outranked his file, so the file was dropped.

Setting `managedSourcesBehavior` to `"merge"` combines the admin sources, which would let both the sandbox setting and the allowlist apply.